"Will we have to bring back the regex cleanup?" asks the lead of a sports-statistics startup. Her match-report extractor gets schema-shaped JSON from Claude through the Claude API, and the company is moving its workloads to Microsoft Foundry, with a Google Cloud project under discussion too.

She can keep relying on structured outputs, the feature that makes Claude's output follow a JSON schema she supplies. It has stable status on each of these platforms:

- Claude API
- Amazon Bedrock
- Amazon Bedrock (bedrock-runtime)
- Claude Platform on AWS
- Claude Models on Google Cloud (Anthropic managed)
- Claude Models on Google Cloud (Google managed)
- Microsoft Foundry

Both of her candidates appear on the list, and on Google Cloud the feature is stable whether Anthropic or Google manages the offering.